**Usage counting in openshell-policy**

Usage per rule in the openshell-policy reference (anthropics/claude-quickstarts) is counted from two kinds of allowed OCSF record: Network Activity (4001) and HTTP Activity (4002). Records are grouped by `firewall_rule.name`. For an NVIDIA OpenShell rule with no `protocol: rest`, traffic produces two lines. The connection is logged under the rule's name and counts as use. The request appears on a second line that carries no rule name, and the collector drops it.